A `/fork` copy in Claude Code, meaning a background session duplicated from your current conversation, gets an extra instruction when it is moved out of your worktree. It is told never to edit that worktree, run commands in it, or enter it. The instruction is given whatever the worktree isolation setting is. The copy has its own row in agent view, a research preview feature opened with `claude agents`.